A plain correct-or-incorrect verdict on a language model's output can be obtained from another model call. The prompt must carry both the text being assessed and a detailed rubric of criteria, and it asks for an evaluation against those criteria that ends in the simple verdict. A reference answer in the evaluation set of Anthropic's Claude Cookbook retrieval augmented generation (RAG) guide, dated July 2024, describes this as the way to have Claude grade LLM outputs.